**Q: We already have Server-to-Server OAuth working against Zoom's REST API. I assume GraphQL needs a whole different auth scheme?**

It doesn't. According to the GraphQL reference in the partner-built Zoom plugin from Anthropic's knowledge-work-plugins repository, the beta Zoom GraphQL API uses the same OAuth 2.0 authentication as the Zoom REST API. Server-to-Server OAuth is supported, and so is user-authorized OAuth. Each request sends the access token as a bearer token in the `Authorization` header and sets `Content-Type` to `application/json`:

```javascript
const headers = {
  'Authorization': `Bearer ${accessToken}`,
  'Content-Type': 'application/json'
};
```

Access tokens are valid for 1 hour, so a process that runs longer than that needs a fresh token.